Lucía, a translator, often leaves Claude Desktop working on a long task and worries that her company's update deadline will cut it off halfway. She has started quitting and reopening the app before big jobs.

Her company has auto-updates enabled and may use `autoUpdaterEnforcementHours` (integer 1–72, since version 1.2581.0), the managed-configuration key for the hours before a downloaded update force-installs. Whether that key is set or unset, the forced restart waits while Claude is mid-task on the device, and it also waits while the update server doesn't answer.

An update usually installs sooner than the deadline anyway, after 10 minutes with no window in use or task running. One exception affects Macs: on macOS outside third-party deployments, if the keychain is still locked and the device is locked or idle, Claude closes instead of restarting.